**The Bedrock role's trust policy in Claude for M365**

The trust policy of the Amazon Bedrock role that the `/claude-for-msft-365-install:setup` wizard creates accepts any ID token that Microsoft Entra ID issues in the tenant for the add-in's application ID. Entra ID makes an application available to all tenant users by default. Any user in the tenant who has the role ARN, which is not a secret, can therefore invoke Claude models at the AWS account's expense. The users and groups chosen at deployment decide only who receives the manifest. Since the role grants just the two Bedrock invoke permissions, the exposure is model spend, not access to data.